Quarterly and half-yearly reviews at the venture fund Airtree need summary reports, and one proposal was to automate fund analysis reporting so that it produces them, captures movements across periods and explains what drove the changes. Travellers could get a briefing tool that automatically assembles what they need about meetings and events on their itinerary. Anyone in the firm could get an instant read on a company's performance and key updates from a portfolio snapshot portal. Partner Jackie Vullinghs named these three as ideas, not finished tools, for Airtree's internal Claude Cowork hackathon.